**Can our security server inspect a file before Claude sees it?**

*We run Claude Enterprise. When someone uploads a file on claude.ai, is there any way for our own system to approve it first?*

Yes, with a file check, which is part of Inference hooks and is in beta for Claude Enterprise organizations. When a member uploads a covered file on claude.ai, Anthropic sends that file's details to the AI security server that your organization runs. Your server then allows or denies the upload. The decision comes before the file is stored and before it reaches Claude, so a denied upload doesn't need to be cleaned up afterward. Some organizations can't use the feature, and it doesn't cover every upload path.